A product manager at a software vendor has two kinds of customers. Individuals use the vendor's note-taking app, which calls Claude, and several companies buy Claude access through the vendor. His team tracks both groups in a spreadsheet, and he wonders whether the Claude API has any notion of who these people and firms are.

It does: the `UserProfile` object. In the Claude API, a `UserProfile` is a record of an entity that a platform serves through the API. An end-user of the platform's product is one such entity, and a company that the platform resells Claude access to is another, so both of his customer groups can be represented this way. Each profile has an ID of the form `uprof_...`, and `GET /v1/user_profiles/{user_profile_id}` returns the details stored for it.